Gareth works in a .NET shop and built a C# MCP server that manages Azure DevOps work items and pipelines. It currently sits on his team's private package feed, and he'd like other developers to discover it.

For NuGet packages, the MCP Registry, which is in preview, currently accepts only the official NuGet registry at `https://api.nuget.org/v3/index.json`. A private feed won't do, so Gareth publishes the package to the official registry. In `server.json`, the file that describes his server to the MCP Registry, he then adds an entry to `packages` with `registryType` set to `"nuget"` and his NuGet package ID as `identifier`:

```json
{
  "registryType": "nuget",
  "identifier": "Username.AzureDevOpsMcp",
  "version": "1.0.0",
  "transport": {
    "type": "stdio"
  }
}
```

The server's own name, `io.github.username/azure-devops-mcp`, belongs in the top-level `name` field.